**Telling two `403` responses apart in Claude Code cloud sessions**

The status code `403` alone does not identify the problem in a Claude Code cloud session or cloud scheduled task, so look at the text that accompanies it. Blocked Claude API calls are the issue when it says `Access restricted by network policy. Contact IT Administrator.` A network error is the issue when the response includes `x-deny-reason: host_not_allowed`.